**Is SEP-1319 going to break my MCP server?**

No. SEP-1319, titled "Decouple Request Payload from RPC Methods Definition", is a non-breaking change for existing Model Context Protocol (MCP) implementations. It is a Standards Track proposal created on 2025-08-08, and its status is Final. The proposal moves the parameters and results of RPC methods into standalone, named schemas that the method definitions then reference, and it asks for no changes from clients and servers that are already compliant.

One caution applies when you read it. A Final SEP is kept as a historical record of the design as it was accepted, so later protocol changes are not reflected in it. For authoritative requirements, check the current MCP specification and its changelog.